**What an update does to each part of `multiagent_20261001`**

`multiagent_20261001` updates are partial in Claude Managed Agents (beta), provided the update keeps that type:

- An omitted setting or field retains its stored value.
- `null` restores the default, including for everything nested inside.
- A `predefined_agents` list overwrites the stored list.
- A setting with a different `type` replaces the stored one, and fields left out of it get defaults.

Each object sent must carry `type`, and an enabled `advisor` must carry `model`. Amazon Bedrock lacks this type. This update changes only the advisor:

```json
{
  "multiagent": {
    "type": "multiagent_20261001",
    "advisor": { "type": "enabled", "model": "claude-opus-5-6" }
  }
}
```